An engineer who manages the phone fleet for a solar installation company pulls a report of installed apps. Some technicians run Claude for iOS older than 1.260916, and others run Claude for Android older than 1.261123. They regularly search past conversations from job sites, and he needs to know whether the app version changes anything now that the company's Claude Enterprise organization uses its own encryption key.

It does. Chat search in Claude for iOS earlier than 1.260916, and in Claude for Android earlier than 1.261123, places the typed terms in the request URL. In an organization with customer-managed encryption keys (CMEK), terms sent that way might be recorded in logs outside the organization's key.

He can flag each phone below the threshold for its platform and update the app, which keeps chat search terms out of the URL.